**As a software company reselling Claude inside its product, is there a way to give customers the most capable models without their safety data question stalling the deal?**

Enterprise Frontier Safeguards (EFS) covers that situation, and offering it to your customers is in beta. EFS is meant for the case where a customer wants Claude's most capable models in your product, but its security team asks where safety data is stored and who reviews it. With EFS, your eligible customers use supported Claude models, and their safety data is kept in a bucket. Either your company or the customer holds that bucket. Only eligible customers and supported models are covered, and your company needs Anthropic's approval before it can offer EFS.